Claire, a freelance consultant, built a Claude Code plugin on her own computer and copied the full location of its settings file into a command. When a client installs the plugin, the command can no longer find that file.

The cause is a hardcoded plugin path. According to the examples in the command-development skill (plugin-dev plugin, anthropics/claude-plugins-official), such a path breaks on different installations, while a path built on `${CLAUDE_PLUGIN_ROOT}` works everywhere:

```markdown
# Wrong - breaks on different installations
@/home/user/.claude/plugins/my-plugin/config.json

# Correct - works everywhere
@${CLAUDE_PLUGIN_ROOT}/config.json
```

The `@` is the file-reference syntax that loads a file into the command, and `${CLAUDE_PLUGIN_ROOT}` is the environment variable that supplies the plugin's location. Claire replaces everything up to her plugin's folder with the variable and keeps only `config.json` after it.